**Using Claude with a service other than Gmail**

After linking Gmail, you may want Claude to work with a different service as well. The approach has two parts: look up a connector for that service, meaning an integration that joins it to Claude, and then connect it. You do the looking in the Connectors directory, which is also where the Gmail connection starts and which claude.ai hosts at https://claude.ai/customize/connectors.